**Final re-run: participants, tasks and failures**

The final re-run of a measured latency search on a Claude API workload is a fresh full pass whose numbers go into the report. It includes the baseline, each result, and no more than two configurations tied with that result, and it uses the set-aside tasks when some exist. A result can fail here, either by missing the quality bar or by breaking the limit on the second wait. Its place goes to the next member of its tied set or the next eligible configuration, and that replacement is re-run in turn.